# Postmortem (illustrative): 400 errors after a detour through Claude Opus 4.7

**Setup.** A service on the Claude API ran conversations on a primary model that has preserved thinking and accepts `role: "system"` messages. Its router sometimes sent a turn to Claude Opus 4.7.

**First failure.** Opus 4.7 rejected those turns with a 400 error. Only select Claude models accept `role: "system"` messages, and Opus 4.7 is not one of them.

**The bad patch.** An engineer deleted the system messages from the stored history and merged their instructions into the saved top-level system prompt. Opus 4.7 then worked, but later requests to the primary model got 400 errors. They failed the prefix check, which ties each thinking block to the `system`, `tools`, and messages that preceded it.

**The correct fix.** The stored history keeps its system messages, and the router builds each request:

- For Opus 4.7, it omits the system messages and puts the needed instructions and tool changes in that one request's top-level system prompt and tools.
- For the primary model, it sends the full stored history with the original system prompt and tools.

On the Claude API, such temporary changes are safe on models without preserved thinking, since the check skips those models and their blocks.

**Reasoning during the detour.** Opus 4.7 belongs to the group of Claude Opus 4.8, Claude Sonnet 5, Claude Haiku 4.5, and earlier Opus, Sonnet, and Haiku models, which read blocks only from each other. It answers without the primary model's thinking, while every Claude model reads the group's blocks.

**Follow-up.** To find similar edits, the team ran `claude update` in Claude Code, then this prompt in the request-building repository:

```text
/claude-api preserved-thinking-migration
```